**Applying `closed` egress mode: first install versus upgrade**

*I've edited `cma-values.yaml` so my self-hosted Claude Managed Agents sandboxes on Kubernetes get no internet. Is there a special command to roll that out?*

It depends on whether the sandboxes chart is already installed. For a first install, nothing special applies. Install the chart with the edited file as you normally would:

```bash
helm install cma kubernetes/chart --namespace cma -f cma-values.yaml --wait
```

An existing install takes more steps. Remove the sandboxes of earlier sessions, following the step of that name in the egress gateway installation procedure, and only then upgrade:

```bash
helm upgrade cma kubernetes/chart --namespace cma -f cma-values.yaml --wait
```

That second path permanently deletes every session's `/workspace` files, so wait for running sessions to end and copy out what you need beforehand.